**Q: I thought the model and permission mode were locked in when the client is created. Do I have to start over to change them?**

You don't. `ClaudeSDKClient` in the Python Agent SDK (`claude-agent-sdk`) can switch both for the current session. `set_permission_mode(mode)` takes a `PermissionMode` and applies it to the session in progress. `set_model(model)` swaps the session's model, and passing `None` returns it to Claude Code's default model.

```python
await client.set_permission_mode("acceptEdits")
await client.set_model(None)  # back to Claude Code's default model
```

Both lines run inside an async function, with `client` as your `ClaudeSDKClient`. Watch for one side effect: when the session is in `auto` mode and the model you select with `set_model()` lacks auto mode support, the session moves to `default` mode.